`read:compliance_user_data` and `read:org_audit` are the two scopes, either one sufficient, that the Claude Compliance API accepts on its user data read endpoints. Those endpoints cover chats, messages, files, artifacts, projects, sessions, organization users, user preferences and group members. `read:org_audit` is a read-only audit scope that covers every Compliance API read endpoint. A valid key that carries neither scope is refused with status 403 and error type `permission_error`, and the message lists the scopes the key has beside the ones the endpoint accepts.